In the project-scope format that Claude Code uses for `.mcp.json`, MCP servers belong inside a key named `mcpServers`. A file that places its servers at the outermost level instead blocks additions, and nesting those entries beneath `mcpServers` resolves the problem. Claude Code flags this layout with the message `Can't add to .mcp.json: it lists servers at the top level`.